**How many agents does a dynamic workflow in Claude Code aim for, and where do I change that?**

Claude Code 2.1.219 set dynamic workflows to default to the medium size guideline, which means aiming for fewer than 15 agents. The guideline is advisory. You can choose a different size, or unrestricted, through the Dynamic workflow size option in `/config`.

That release also added a settings key, `workflowSizeGuideline`, which lets any settings file set the guideline. While a settings file does set it, the corresponding row in `/config` is hidden, so a missing row there is a cue to check your settings files.